Factory technicians type free-form shift notes, and a Claude-based tool marks each note as "equipment fault" or "no fault". The developer invented her own score, subtracting points for mistakes by feel, and nobody on the team can interpret it.

This is a classification task, and in an eval of a Claude app the natural metric family for classification is the confusion matrix, the tally of predicted labels against true labels. Treating fault notes as positives, she reports each of these separately:

- **Precision** on the positives: of the notes marked as faults, the share that really are.
- **Recall** on the positives: of the real faults, the share that were marked.
- **Specificity** on the negatives: of the no-fault notes, the share left unmarked.
- **False-positive rate**: the share of no-fault notes wrongly marked.

Overall accuracy stays in the report alongside these four. It is one metric among five and does not replace the others.